# Practice problems: platform support for progress updates

Progress updates are the notes that Claude writes between tool calls to say what it found and what comes next. Displaying them is a beta feature of the Messages API, and the supported models depend on the platform.

**1. A team uses Claude Fable 5 on Microsoft Foundry (hosted on Azure). Is the beta available?**
No. That platform lists only Claude Opus 5.5, Claude Sonnet 5.6 and Claude Sonnet 5.5. Microsoft Foundry (hosted on Anthropic) does include Claude Fable 5.

**2. Can Claude Mythos 5.1 show updates on Claude Platform on AWS?**
No Claude Mythos model is listed there. Its models are Claude Fable 5.2, Claude Fable 5.1, Claude Fable 5, Claude Opus 5.6, Claude Opus 5.5, Claude Sonnet 5.6 and Claude Sonnet 5.5.

**3. Does Amazon Bedrock support Claude Sonnet 5.6 for this feature?**
Amazon Bedrock covers Claude Fable 5.1, Claude Mythos 5.1, Claude Fable 5, Claude Opus 5.5 and Claude Sonnet 5.5, so it does not. Amazon Bedrock (bedrock-runtime) is a separate entry and does support that model.

**4. Where does Claude Mythos 5.2 work?**
It works on the Claude API, both variants of Claude Models on Google Cloud (Anthropic managed and Google managed), Microsoft Foundry (hosted on Anthropic), and Amazon Bedrock (bedrock-runtime). Those five also support Claude Fable 5.2, 5.1 and 5, Claude Mythos 5.1, Claude Opus 5.6 and 5.5, and Claude Sonnet 5.6 and 5.5.

**5. Which request body fields turn updates on for bedrock-runtime?**
The display value goes in `thinking`, and the beta goes in the `anthropic_beta` array:

```json
{
  "anthropic_beta": ["thinking-display-updates-2026-08-18"],
  "thinking": {"type": "adaptive", "display": "updates"}
}
```